A freelance designer's tutorial looks flat. The screen stays at one size throughout, the button he clicks is hard to spot, and there is no sound apart from his voice. He wants it to look finished.

With the Tella connector from the Claude marketplace, Claude can apply what the listing calls Tella's "signature polish" to a video in his Tella library. The visual options are automatic zooms, camera and screen layouts, backgrounds, blurs, highlights and overlays. For audio, the listing names background music, and its auto-polish feature also adds sound effects. Auto-polish is described as generating zooms and layouts and adding music, sound effects and overlays. The designer asks in plain language, for instance for automatic zooms, a highlight and background music on the tutorial.